**Smoke test for Azure managed identity federation with Claude: where do I run it, and what counts as a pass?**

Run it on the Azure resource that holds the managed identity, whether that is a VM, VM Scale Set, App Service, Functions or Container Apps. The code should fetch the Microsoft Entra token from the platform's token endpoint and exchange it at Anthropic's `POST /v1/oauth/token`. Workload Identity Federation is working when the exchange meets three conditions:

- The status is `200`.
- `access_token` starts with `sk-ant-oat01-`.
- `expires_in` is present, and its unit is seconds.

That `access_token` is the short-lived Anthropic credential used to call the Claude API. A rejected exchange returns a `401` `authentication_error` with the message `Authentication failed` instead.